An owner who has connected no tools at all can still run any skill in Anthropic's Small Business plugin, because each skill's zero-connector fallback, such as a CSV upload or pasted text, remains available at all times. A missing "required" connector closes off only the connected way of running that skill. This rule is set out in the plugin's connector map, the file `connector-map.md` in the smb-router skill.